**Q: We provision plugin marketplaces for Claude Desktop through MDM, and we also run a bootstrap server. Can marketplaces vary by user, and does a bootstrap response without that key wipe the MDM ones?**

Yes to the first, no to the second. Claude Desktop v1.19367.0 (2026-07-07) updated `allowedPluginMarketplaces`, the key for provisioning plugin marketplaces in third-party (3P) deployments, so that it can be delivered per-user through the bootstrap server. A bootstrap response that omits the key leaves the marketplaces provisioned through MDM (device management) in place. You can therefore send the key only for users who need it. Note that `allowedPluginMarketplaces` was marked beta in that release.